A Claude user who wants to act in other apps straight from a conversation, set up automations that run by themselves, and handle all app connections from a single place can use a marketplace connector that claims a reach of 10k+ apps. That connector is Zapier, and its entry in the Claude marketplace is found at claude.com/marketplace/plugins/zapier-connector.